Keeping control, auditability, and reliability while using large language models (LLMs) in sensitive and complex workflows was possible, according to one security company's CTO, because of a design choice: Claude, and LLMs generally, were implemented as a fully autonomous system and not as a chatbot. The company is Kai, which builds an AI-native platform for autonomous defense, and the CTO is its co-founder Damiano Bolzoni.